**Code review: a Terraform definition for a minimal Claude Managed Agent**

A pull request defines an agent for Claude Managed Agents (beta) that should have only shell access plus file reading and writing. With the Terraform provider, the built-in toolset belongs in the `tools` argument of an `anthropic_beta_agent` resource. The author submitted this:

```hcl
tools = [
  {
    agent_toolset_20260401 = {
      configs = [
        { bash = { enabled = true } },
        { read = { enabled = true } },
        { write = { enabled = true } },
      ]
    }
  },
]
```

**What is right.** The shape matches the provider. The toolset is keyed by its own name, `agent_toolset_20260401`, and each tool in `configs` is keyed by the tool's name, unlike the JSON form, which uses a `name` field.

**What is wrong.** Nothing has been restricted. Including `agent_toolset_20260401` enables all of its tools by default, so marking three of them as enabled leaves `edit`, `glob`, `grep`, `web_fetch` and `web_search` active as well.

**Requested change.** Set a baseline. The `default_config` object applies to every tool in the set, and entries in `configs` override it for individual tools. Turning the baseline off makes the three entries act as an allowlist:

```hcl
tools = [
  {
    agent_toolset_20260401 = {
      default_config = { enabled = false }
      configs = [
        { bash = { enabled = true } },
        { read = { enabled = true } },
        { write = { enabled = true } },
      ]
    }
  },
]
```

With this version the agent starts from an empty set and gains exactly `bash`, `read` and `write`.